Dele manages support for an online electronics shop. His keyword counter stumbles on mixed reviews, where the item is fine but the service is not, and he wants to see real output before asking his developer to switch approaches. Sentiment scoring through Claude's tool use gives separate positive, negative and neutral numbers as JSON.

The Claude Cookbook's JSON extraction recipe (April 3, 2024) ran a mixed review in Python through `claude-haiku-5-5`, using a custom tool named `print_sentiment_scores`. The text was: "The product was okay, but the customer service was terrible. I probably won't buy from them again." The tool call's input came back as:

```json
{
  "positive_score": 0.1,
  "negative_score": 0.7,
  "neutral_score": 0.2
}
```

Each field was defined as a required number, described as ranging from 0.0 to 1.0. Dele's developer would find the object in `content.input` of the response's `tool_use` block.